Tool search pairs with the `defer_loading` marker on the Claude API so that tool definitions load only when needed. This matters because any definition attached to a request is input on every turn, and a few MCP servers can contribute hundreds of definitions. Mark the extra tools `defer_loading`, but leave the 3 to 5 most used tools loaded, which lets Claude call them directly with no search beforehand.